"Edwin Aldrin" and "Buzz Aldrin" are one astronaut, yet a heuristic that compares strings fails to connect them. Handing the names to `claude-sonnet-5-5` along with the descriptions captured at extraction time gives the model enough context to place them in one cluster under a canonical name. The Claude Cookbook guide "Knowledge graph construction with Claude" calls this stage entity resolution and uses it in place of brittle string-similarity heuristics.